A food bank's volunteer coordinator wrote the job in one sentence: read the donations spreadsheet, look up pantry opening hours online, post shortages to Slack and produce a delivery plan. The developer's habit is to launch the agent and fix whatever breaks.

A Claude Managed Agents config can be checked beforehand by walking that sentence clause by clause against five tests:

- **Verbs:** each maps to an enabled tool or MCP server. "Look up" needs `web_search` or `web_fetch` set to `enabled: true`; "post" needs the Slack MCP server.
- **Credentials:** every MCP server and repo mount has one.
- **Hosts:** the pantry sites and Slack are reachable under the environment's networking choice.
- **Resources:** every referenced file, repo or dataset is mounted, including the spreadsheet.
- **Completion:** "done" is checkable, for example a plan with a driver and time for each pantry.

Any gap gets resolved before the session runs.